**Q: When did Claude Sonnet 4.6 come out, and how long can I count on it? I'm putting together next year's roadmap.**

Claude Sonnet 4.6 was released on February 17, 2026. Anthropic's retirement commitment for the model is "not sooner than February 17, 2027", one year after release. Read that date as the earliest possible retirement and not as a scheduled shutdown: the model will not be retired before then, but the wording does not say it will be retired on that day. For a roadmap, February 17, 2027 is the date up to which you can plan on Claude Sonnet 4.6 being available. Anthropic's model deprecations page lists lifecycle status and retirement commitments for every Claude model.